**Someone on a design review call mentioned "App Attest" and "Workload Identity Federation" for our Claude project. I nodded along. Are those add-on products or something?**

Both are authentication methods for Claude Platform. They belong in the same category as the two options you likely know already, API keys and signing in with the `ant` CLI, which brings the total to four.

Workload Identity Federation has a clear use case: set it up when your code runs in CI or on a server with an identity provider, where it takes the place of the CLI sign-in recommended for local development. For App Attest, and for how all four methods differ, read the comparison in the Claude Platform Authentication guide before your next review.